# Glossary: terms that come up when adopting Claude Fable 5.2 or Claude Mythos 5.2

**Adaptive thinking.** The reasoning mode in which the model determines when to think and how much. It is always on for `claude-fable-5-2` and `claude-mythos-5-2`.

**Effort.** The parameter that controls how deeply these two models think. All five levels are supported, and `high` is the default. Use it in place of a manual budget, because `thinking: {type: "enabled", budget_tokens: N}` returns a 400 error on both models.

**CMEK.** Customer-managed encryption keys. In an organization that uses them, neither model offers structured outputs.

**Structured outputs.** The name covers two features: strict tool use (`strict: true`) and JSON outputs (`output_config.format`). A CMEK organization removes both settings from its requests and validates the output in its own code.

**Covered Model.** A designation that both 5.2 models carry. They require 30-day data retention, and on the Claude API a request fails when the organization or workspace lacks it.

**Legacy ZDR.** A legacy zero data retention arrangement. It doesn't include these models unless Anthropic expressly authorizes it. An organization with one should contact its Anthropic account team or configure retention for individual workspaces.

**Account-bound thinking.** Thinking blocks from either model work only in the account that produced them or in an account linked to it. The API drops a block sent by any other account before the model receives it, and the request succeeds.

**`input_transformations`.** The response field that lists each dropped account-bound block with `reason: "organization_binding_mismatch"`. The listing requires the `thinking-binding-controls-2026-08-01` beta header and applies on the Claude API and Claude Models on Google Cloud (Google managed).